**Retrying a delete that will never succeed**

A sync worker at a grocery wholesaler removes any network rule missing from its config file. One rule shows up in every listing, fails every delete, and is queued for another attempt, filling the logs overnight.

That rule is a read-only domain entry in a Claude Tag Bundle. An entry becomes read-only when it has a setting that the Claude Tag API can't set, such as a condition, its own priority, or an approval requirement. The API (beta, for Claude Enterprise organizations only) still returns the entry, with `read_only` equal to `true`. An update or a delete returns `400` with `domain_read_only`.

The worker needs two changes. It should check `read_only` on each entry from `GET /domains` and skip those marked `true`, and it should stop retrying when the error code is `domain_read_only`.